**Briefing: the June 26, 2026 Claude API rate limit update**

On June 26, 2026, Anthropic published a changelog entry titled "Higher API rate limits and three simpler usage tiers." It concerns API accounts, meaning organizations that use Claude through the Claude API, and it was filed under the Engineering department.

Two terms matter for reading the announcement. A rate limit is a cap on how much an organization can use the API over a period of time. A usage tier is the level an organization is placed in, and its rate limits are set by tier.

The update had three parts:

1. **Higher limits.** Anthropic raised the Claude API rate limits.
2. **Matching limits across model families.** At every usage tier, Claude Sonnet and Claude Haiku received the same limits as Claude Opus. The match holds in all tiers, not only in one of them.
3. **Fewer tiers.** The set of usage tiers was cut down to three, called Start, Build, and Scale.

The second and third parts fit together. In the Start tier, the Sonnet and Haiku limits equal the Opus limits for Start. The same is true within Build and within Scale. Anthropic's own one-line summary of the change reads: "Claude Sonnet and Haiku limits now match Claude Opus at every tier, and the usage tiers are now Start, Build, and Scale."